Saying only what an Agent Skill does is not enough for the text that Claude uses to decide on triggering. "Extract text and tables from PDF files" covers the function, and a sentence such as "Use when working with PDF files" covers the occasion. Both parts are required, since Claude compares the user's request with this text when determining whether to trigger the Skill. The text belongs in the `description` field of the Skill's YAML frontmatter.